The stream helper `client.messages.stream(...)` in the Anthropic Python SDK yields `"text"` events and `"input_json"` events, among others. A `"text"` event exposes prose through `event.text`, and an `"input_json"` event exposes a piece of tool input through `event.partial_json`.

```python
for event in stream:
    if event.type == "text":
        print(event.text, end="", flush=True)
    elif event.type == "input_json":
        print(event.partial_json, end="", flush=True)
response = stream.get_final_message()
```

One loop can therefore show both kinds of output as they arrive. The fragments are meant for display. Validation and execution use `block.input` from the `tool_use` blocks of `response`, the message that `get_final_message()` returns.